A florist chain's engineer scripts a fresh encryption key for an Amazon S3 bucket, forgets to enable rotation, and still sees the Claude Console's check pass. She assumes the key is fine.

It isn't yet. The bucket serves customer-owned storage in Enterprise Frontier Safeguards (EFS, in beta), which keeps Sealed Safety Data in your own cloud account. **Test setup** only confirms that Anthropic can use the KMS key through Amazon S3. It doesn't inspect the key's policy or settings such as rotation.

A key built with your own tooling has to match the one in the CloudFormation template from the **Connect storage** dialog:

- single-region and symmetric, with rotation on
- in the same AWS account and region as the bucket
- carrying the template's key policy

She needs to compare the policy and settings with the template herself and turn rotation on.